A property management startup wants its Claude-powered back office to work with owner presentations, rent spreadsheets, tenant letters and PDF statements. The team is about to write long format-specific prompts for each file type. Anthropic already provides pre-built Agent Skills for these document tasks. Skills are packaged instructions and resources that Claude uses automatically when relevant, and on the Claude API each pre-built one is referenced by a short `skill_id`:

| Document task | `skill_id` |
| --- | --- |
| PowerPoint | `pptx` |
| Excel | `xlsx` |
| Word | `docx` |
| PDF | `pdf` |

In a Messages API request, the developer lists the `type` and `skill_id` of each wanted Skill in `container.skills` and includes the code execution tool, since Skills run in its container. A request for rent spreadsheets and tenant letters would reference `xlsx` and `docx`.